**Two paths to the same task hook**

An agent team teammate in Claude Code may finish its turn with tasks still in progress. Separately, any agent may use the `TaskUpdate` tool to explicitly set a task to completed. These cases look different, yet Claude Code handles them with one hook event, so a single handler covers both the end-of-turn case and the explicit update. That shared event is `TaskCompleted`.